Dev coaches a youth football team on weekends. At his day job, an administrator had to switch something on before Claude could send mail or edit calendars. Now he wants Claude to email parents from his private Live address, and he is hunting for the same switch on his Pro plan.

There isn't one. Claude's Microsoft 365 connector supports personal Microsoft accounts on Free, Pro, Max, and Ultra plans, and for those accounts no admin setting governs the write tools, the tools that send or change things instead of only reading. They become available as soon as the account is connected. Dev only has to connect the Live account and consent for himself.

Three constraints on the write tools remain in force for personal accounts: attribution, rate limits, and the attachment restriction.